The automatic prompt caching pattern in the Claude API TypeScript SDK is an ordinary `client.messages.create` call with one added property. `cache_control: { type: "ephemeral" }` is a sibling of `model`, `max_tokens`, `system` and `messages`. Because the property lives at the top level of the request, `system` keeps its plain string form and needn't be rewritten as an array of blocks.

```typescript
const response = await client.messages.create({
  model: "claude-opus-5-6",
  max_tokens: 16000,
  cache_control: { type: "ephemeral" },
  system: "You are an expert on this large document...",
  messages: [{ role: "user", content: "Summarize the key points" }],
});
```